Some self-hosted Claude Managed Agents deployments run workers separately from the Kubernetes sandbox chart or the Docker Compose stack. If yours does, the upgrade has an extra step after your clients go quiet and running sessions finish: a graceful stop for every session on those workers. Your self-hosted server is the destination for these requests, and `api.anthropic.com` is the wrong one. The step is complete once no work item is `stopping`.